**One session, start to finish: when each orchestration reminder is sent**

This timeline follows a conversation in Anthropic's Python orchestration mode example for the Claude API (model `claude-opus-5-6`). The mode is a session-level switch for fanning work out to parallel subagents through a tool named Workflow. Each reminder is a mid-conversation system message, a feature that needs a supporting model and platform.

**Before the switch.** The mode is off, and Workflow is subject to per-request opt-in.

**The mode turns on.** The program sends `MODE_ENTER` once. It directs the model to prefer the most exhaustive, correct answer over the fastest, to call Workflow on every substantive task with a size that follows the problem's natural decomposition rather than the tool's maximum, and to work alone only on conversational or trivial turns. The intended pattern from here on is to scout a task first and then fan it out.

**Several user turns pass.** The full text is not repeated. A single line is re-sent at an interval set by a constant:

```python
TURNS_BETWEEN_REFRESHERS = 10
MODE_REFRESH = "Orchestration mode is still on. Use the Workflow tool; see its standing consent section."
```

**The mode turns off.** One exit notice goes out:

```python
MODE_EXIT = (
    "Orchestration mode is off. The Workflow tool's standard opt-in rule applies again."
)
```

Workflow is then back to opt-in for each request.

Two properties hold across the whole session. The reminders stay brief by design, since their job is to flip the mode and refer the model to the Workflow description, which contains the heavyweight instructions. The top-level `system` field is identical on every request, whether the mode is on or off, so switching leaves the cached prefix intact.